Spun out of a larger lab, a battery-materials company is drawing up a roadmap for an internal literature-review tool on Claude Platform. The developer has penciled in two days for Anthropic's approval and left blank the rows for release status and governing terms.

Enterprise Frontier Safeguards (EFS) is for established organizations that Anthropic can verify from public records, so the first thing to consider is whether the spinout fits that description. Two days is too tight a plan, since review can take several weeks.

The blank rows have answers too. EFS is in beta. It is available under the company's agreement with Anthropic, such as the Internal use only terms, the Commercial Terms of Service (https://www.anthropic.com/legal/commercial-terms) and the Service Specific Terms (https://www.anthropic.com/legal/service-specific-terms). The application itself goes through the Verification Portal, Anthropic's site for applying to programs.